A freelance developer, Ingrid, has three client projects to put online: a Ruby web app, a plain static site for a dentist, and an old service written in Haskell. She wonders whether one hosting tool can take all three.

Ample Computer, the hosting plugin in the Claude marketplace, treats them in two ways, according to its listing. It sets up apps on its own when they are written in Node.js, Python, Go, Ruby, PHP, Java, .NET, Elixir or Rust, and it does the same for static websites. The Ruby app and the dentist's site both fall in that group. Haskell is not on the list, so the other route applies: for any other language, Claude can create a server, install what the app needs and run it there.